An amateur football league's stats bot uses one remote tool server. A volunteer developer wants to organise its tools into two groups, fixtures and player records, and plans to point two `tools` entries at that same server, each under a label of its own.

The Claude API's MCP connector (beta flag `mcp-client-2025-11-20`), which lets Claude call tools on a remote MCP server, does not allow that layout. A toolset is tied to its server by name: the `mcp_server_name` in an `mcp_toolset` entry must match a `name` in `mcp_servers`, so it cannot be a free label. Every server must also be referenced by exactly one toolset, which rules out two entries for one server as well as none.

A valid pair in Python, passed to `client.beta.messages.create(...)`:

```python
mcp_servers=[{"type": "url", "url": "https://example/sse", "name": "example-mcp"}],
tools=[{"type": "mcp_toolset", "mcp_server_name": "example-mcp"}],
```

Per-tool settings go in that single toolset's optional `configs` field, keyed by tool name.